**Controlling fallback speed requires named models**

To decide whether a server-side fallback attempt on the Claude API runs fast or standard, list the fallback models by name, since per-attempt speed is set with `speed` on each model's entry. A developer who wants every fallback at standard speed, for example, names each model and adds `speed: "standard"`. The setting that rules out this control is `fallbacks: "default"`, under which entries cannot carry `speed`.